**DirectBooker sounds like a tool for planning vacations well in advance. If my flight got cancelled and I needed a bed near the airport tonight, I'd have to look elsewhere, wouldn't I?**

No, the plugin is described as covering that case too. DirectBooker's Claude marketplace listing gives a range that runs "from a last-minute airport room tonight to a resort or wellness retreat booked weeks ahead," and says the plugin helps you plan your trip and book across it. A same-night airport stay is one of the two examples it picks, and the planned resort or wellness retreat you had in mind is the other. Both short-notice and advance trips fall within what DirectBooker says the hotel plugin is suited to.